Giving Claude Code access to Sentry through the Model Context Protocol (MCP) takes two steps, one in the shell and one in a session. The shell step registers the server with `claude mcp add --transport http sentry https://mcp.sentry.dev/mcp`, and it fails if that name was already added at the same scope. The session step is the OAuth sign-in, which you complete by following the steps in your browser after entering `/mcp` at the Claude Code prompt.